An engineer at a ticketing marketplace wants every part of her Claude organization's setup in code. Her Terraform runs use a credential with the `org:admin` scope, and the last item on her list is the federation rule that grants `org:admin` itself.

That item can't move into Terraform. Even when the Anthropic Terraform provider holds an `org:admin` credential, some changes need the Claude Console, and managing a federation rule that grants that scope is one of them.

On the Claude API, the `org:admin` token is still what the provider needs for resources such as `anthropic_federation_issuer`, `anthropic_federation_rule` and `anthropic_service_account`. It just doesn't cover every change. She manages the admin-granting rule in the Claude Console. Since that rule is one example among the Console-only changes, she should expect that others may need the Console too.